**Q: How do I decide which tasks can go to separate Claude Code sessions? I assumed any two tickets could run side by side.**

Not any two. The dividing line is files. Split the work into tasks that touch different files, and give those to parallel sessions, each a separate Claude Code instance in its own Git worktree. The plan produced in plan mode is the tool for this, because it shows where the work is independent. Tasks that share files belong in a single session, run one after another. For example, if two tickets both edit the same routing file, queue them in one session; a third ticket that touches only unrelated files can run in its own session alongside them.